Claude's Excel Skill (`xlsx`) has a recommended workbook size in the Claude Cookbook notebook "Claude Skills for financial applications" (October 15, 2025): 2-3 sheets. The recommendation rests on the authors' own testing, which found that this size works reliably and generates quickly. The notebook, configured for `claude-sonnet-5-5` and the beta Skills API, follows the advice itself with a 2-sheet financial dashboard.